**Q: In the MCP Inspector I can see `docs://documents` under "Resources", but `docs://documents/{doc_id}` isn't in that list. Did I define it wrong?**

Its absence from that list is expected, because the MCP Inspector, the browser tool for testing Model Context Protocol (MCP) servers, shows the two types of resource separately. "Resources" holds direct resources, the ones with static URIs like `docs://documents`. "Resource Templates" holds templated resources, which accept parameters in their URIs. Since `docs://documents/{doc_id}` has a parameter, look for it under "Resource Templates".

Click any resource to test it. The inspector then displays the exact response structure your client will receive. Reading `docs://documents` on a server that lists its documents there, for example, returns a JSON list of file names such as `deposition.md` and `plan.md`.